**In review** on the application's page tells you that the submission went through for Enterprise Frontier Safeguards (beta) in Anthropic's Verification Portal. Two other sights mean something different. A message after submitting that your organization isn't eligible yet means the portal didn't send the application, so don't wait for a decision. A button such as **Accept terms** or **Set up organizations** shown in place of the application means your company is already eligible and moves on to Finish setup.